**How many kinds of Zoom Marketplace app are there? I just want the lay of the land before I register anything.**

There are three, according to the App Types reference in the partner-built Zoom plugin for Claude, which lives in Anthropic's knowledge-work-plugins repository. A General App is the flexible option, where you configure surfaces (the Zoom products the app interacts with), embeds, OAuth and webhooks. A Server-to-Server OAuth app handles backend automation and involves no user authorization. A Webhook Only app receives events and has no API access at all. The reference presents the choice as picking the app type that suits the integration you are building.